Site owners contact a web hosting company when a migration has gone wrong. Sorting it out means going back and forth about settings, error messages and what was already tried. The developer building a chat agent for these cases on the Claude API also has a cost target and customers who dislike waiting, and has to pick a model.

Model choice for a customer service agent comes down to trade-offs among cost, accuracy and response time. Claude Opus 5.6 is the suggested place to start because it balances all three. It suits even the most complex support scenarios, the ones that need deep reasoning across long, multistep conversations, and a failed migration is that kind of case.

If replies from Claude Opus 5.6 prove slow in testing, the first adjustment is a lower effort level. Claude Haiku 5.5 is the model to try if speed is still lacking.